`[runner:fatal]` appears in the line that a Claude Code self-hosted runner prints for most causes of a failed start; the line says why, and the runner then exits. For some causes the line begins with `error:` instead. Those include flags the runner can't parse, an environment secret it can't read, and a base directory it can't create or write to. After an `error:` line, the next line points to `--help`. Runners belong to self-hosted environments, which are in public beta on Team and Enterprise plans.